An invoicing service streams line items from Claude as JSON and passes the text to its parser the moment the stream closes. On a very long invoice, the parser receives JSON that stops mid-object, and the import job fails with a syntax error.

The service uses JSON outputs (`output_config.format`), part of structured outputs on the Claude API, which make Claude's response follow a schema. A schema doesn't prevent a response from ending early: a refusal or the token limit can cut it short. The stop reason, the value that says why Claude stopped, is the thing to inspect.

In a streamed response, the stop reason comes in the `message_delta` event. The service should collect the streamed pieces, read the stop reason from `message_delta`, and only then decide whether to parse and use the output. Responses that ended early can go to an error path instead of the importer.